Custom objects and fields in a CRM (customer relationship management) system are the subject of four tools offered by a plugin in the Claude marketplace. Fields are addressed by `create-or-update-fields` and `delete-fields`, while `create-custom-object` and `update-custom-object` address custom objects. The plugin that includes all four is Clarify, which connects the Clarify CRM to Claude.